**Claude for iOS isn't showing up in my App Store**

*I searched the App Store for the Claude app and got nothing useful. Was it pulled?*

A missing listing can come down to your own setup. There are three things to check when Claude for iOS can't be found in the App Store. You may be located in a region where Claude isn't supported; the Help Center page at https://support.claude.com/en/articles/8461763-where-can-i-access-claude covers where Claude is available. You may be using an unsupported device. Or your operating system may be too old, since the app supports iOS 18.0 and above and iPadOS 18.0 and above. Make sure you searched for "Claude by Anthropic" as well.